# Troubleshooting: your tunnel's CA fingerprint is missing or doesn't line up

**Applies to:** Claude Enterprise MCP tunnel installs on release 3.0.0 or later.

**What a good result looks like:** a string of 64 lowercase hexadecimal characters with no colons. It is the SHA-256 fingerprint of the certificate authority (CA) certificate, and you compare it with the CAs under **Certificates** on the tunnel's page. If your result differs, compare what you typed with the points below.

**The value has colons or capital letters.** Check that the pipeline ends with `cut -d= -f2 | tr -d : | tr A-F a-f`. The two `tr` stages remove the colons and lowercase the letters.

**The Helm command gives no fingerprint.** Its opening stages should read:

```bash
kubectl -n mcp-tunnel get secret mcp-tunnel -o jsonpath='{.data.ca\.crt}' | base64 -d |
  openssl x509 -noout -fingerprint -sha256 | cut -d= -f2 | tr -d : | tr A-F a-f
```

- Look for the backslash in `ca\.crt`, which escapes the dot in the key name.
- Confirm that `base64 -d` comes before `openssl x509`.
- If the install has another install name, confirm that it replaced `mcp-tunnel` as the namespace and also as the secret name.

**The install uses your own server certificate.** In that case the Helm command is the wrong one. Change to the directory that holds the `ca.crt` of the CA that signed the `tls.crt` now deployed on this install, and run:

```bash
openssl x509 -in ca.crt -noout -fingerprint -sha256 | cut -d= -f2 | tr -d : | tr A-F a-f
```

Your most recent CA is not necessarily that signer, so check before relying on the result.